`.claude-security/threat-model.md` is the file in which the Claude Security plugin saves a threat model after you choose **Yes** on the draft that `/claude-security:threat-model` shows. Check the draft before accepting it, because a wrong statement can hide a vulnerability from a later scan. To be sure that a scan in Claude Code reads the file, name it in your request:

```text
/claude-security scan this repository, and read .claude-security/threat-model.md first
```